**How do I decide between training a classic ML classifier and using Claude for support tickets? I'd like a checklist.**

Anthropic names seven indicators that favor an LLM such as Claude over traditional ML for a classification task like ticket routing:

1. You have limited labeled training data.
2. Your categories are likely to change or evolve over time.
3. You need to handle complex, unstructured text.
4. Your classification rules are based on semantic understanding.
5. You need explanations for classification decisions.
6. You want to handle edge cases and ambiguous tickets more effectively.
7. You need multilingual support without maintaining separate models.

Compare each item with your own ticket queue and your support team's requirements to see which ones describe your situation.